An operations director with no legal training is reading a review of a new AI law and might well put any date she sees straight on the calendar.

The reg-gap-analysis skill in the AI Governance plugin of Anthropic's claude-for-legal repository anticipates that a non-lawyer may not know a `[verify]` tag means the item needs checking. Claude reads `## Who's using this` in the plugin's CLAUDE.md. If Role is Non-lawyer and a date, deadline, phase-in, threshold or effective date is uncertain, the inline assertion becomes "effective date: confirm with counsel" or "threshold: confirm with counsel".

Those items are collected in a final section titled "Things I'm not certain about — ask your attorney to confirm before relying on this:", each listing what was said, what is uncertain and why it matters to the gap. Lawyer-role users keep the inline `[verify]` tags.